Nobody set up saved notes when a car-wash chain launched its booking agent on Claude Managed Agents. Forty conversations later, the developer wants Claude to pull lasting lessons out of them, but has nothing to start from except the transcripts.

Dreams, in research preview on the Claude API with access by request, take a pre-existing memory store (the agent's saved notes) as well as sessions. When no store exists, the developer creates an empty memory store first and passes it as the `memory_store` input. In Python, with `empty_store_id` holding the new store's ID and `session_ids` the forty session IDs:

```python
dream = client.beta.dreams.create(
    inputs=[
        {"type": "memory_store", "memory_store_id": empty_store_id},
        {"type": "sessions", "session_ids": session_ids},
    ],
    model="claude-sonnet-5-6",
)
```

Forty is within the limit of 1 to 100 sessions. The insights land in a separate output store, and the empty input store stays unmodified.